**Zoom Video SDK on iOS: five scenarios in the Zoom plugin**

The Zoom plugin is a partner-built Claude plugin for planning, building and debugging Zoom integrations. It lives in Anthropic's `anthropics/knowledge-work-plugins` repository on GitHub, under `partner-built/zoom-plugin`. Its `video-sdk` skill has an iOS folder, and that folder holds a page titled "iOS High-Level Scenarios" at `skills/video-sdk/ios/scenarios/high-level-scenarios.md`. The page names five kinds of iOS app built with the Zoom Video SDK:

1. Concierge mobile sessions
2. Premium creator rooms
3. Mobile field diagnostics
4. iOS-first support escalation
5. Training cohorts

Each entry is short and pairs the purpose of the app with a point of design or implementation. The first and third entries show the pattern.

A concierge mobile session is a consultation room on iOS that carries the app's own branding and has role-based controls, meaning that the controls depend on a participant's role. The design point concerns the connection. The plugin calls for "Tight UX around reconnect and network transitions," so the user experience has to cover the moments when a device reconnects or its network changes.

Mobile field diagnostics is built around the camera. The app sends real-time camera streams to an expert reviewer, who watches what the device is capturing. The plugin adds metadata tagging on key media events, that is, attaching descriptive data to the important events in the media. It marks this tagging as optional, so the live stream to the reviewer is the core of the scenario and the tags are an addition that a given app may include or omit.